**Q: We're taking a subscription software deal to investment committee. Which parts of Claude for Financial Services help with the numbers and the memo?**

Three skills in the private-equity plugin of Anthropic's Claude for Financial Services repository apply. The unit-economics skill, triggered by `/unit-economics`, covers ARR cohorts, LTV/CAC, net retention and revenue quality. The returns-analysis skill, triggered by `/returns`, produces IRR/MOIC sensitivity tables. The ic-memo skill, triggered by `/ic-memo`, drafts the investment committee memo.

The memo is a draft only. Under the repository's terms, this work product is for review by a qualified professional, and you are responsible for verifying outputs.